**One Agent Skill test case is far slower than the rest**

After benchmarking an Agent Skill, look at durations and token counts per test case as well as the averages. A single eval may stand out by consuming much more time or many more tokens than its neighbors, say running three times as long. The numbers show that something slowed the run but not what it was. To find the bottleneck, open the complete record of the model's actions during that run, which is called the execution transcript.